**Q: Hi! I'm about to try my very first call to the Claude API this weekend. Is there anything I have to set up beforehand, or can I just run the script?**

Some setup comes first. Calling the Claude API requires a Claude Console account and an API key from platform.claude.com. Before the first call, open the Billing page in the Claude Console and check that you have credit. If there is none, add credit on that same page. With the account, key and credit in place, you can send a request using `messages.create` from Anthropic's Python SDK (`anthropic`) or TypeScript SDK (`@anthropic-ai/sdk`).